Download file content, the Compliance API's file content endpoint for Claude Enterprise, streams whatever claude.ai stored for a file. That is not always what the user uploaded. An image can be served as a processed copy. Some documents attached to chats, for example Word files, PowerPoint files, and some PDFs, are stored as extracted text, which the endpoint returns under the original file name. The original of such a document is not available through the Compliance API.